"Add marketplace from GitHub" is the Cowork option that brings in the financial services plugins. The path to it is as follows:

1. Open the Claude Desktop app and select the Cowork tab in the mode selector.
2. Select "Customize" on the left sidebar, then "Browse plugins".
3. Select "Personal", click the "+" button, and choose "Add marketplace from GitHub".
4. Enter the repository URL `https://github.com/anthropics/financial-services`.

The available financial services plugins then appear in the marketplace, ready to install.